On her laptop's 80-column terminal, a QA engineer's Claude Code bottom bar ends in `…` instead of showing the context percentage. Her line is 79 characters long, so she expected it to fit.

Claude Code adds spacing on each side of the status line, the bar that displays a configured script's output. To avoid truncation, a line must be at least four columns narrower than the terminal. In Bash, using the `COLUMNS` environment variable that Claude Code sets to the terminal width:

```bash
max_width=$((COLUMNS - 4))
```

At 80 columns that gives 76, so her 79-character line is too long. If the optional `padding` field is set under `statusLine`, she must also subtract twice its value. With `"padding": 2`, that means:

```bash
max_width=$((max_width - 2 * 2))
```

The limit then drops to 72 columns in the same terminal.